An engineer at a game studio, Kofi, is defining a typed record for what comes back after his internal bot grants someone a bigger spending cap. He needs to know which fields to expect and how to confirm success.

A successful call to the Claude API's Approve Spend Limit Increase Request endpoint (`POST /v1/organizations/spend_limit_increase_requests/{spend_limit_increase_request_id}/approve`) returns HTTP 200 with the updated request object. It carries `"type": "spend_limit_increase_request"` and `"status": "approved"`. The remaining top-level fields are `id`, `actor` (who submitted the request), `created_at`, `period`, `resolution` (how it was resolved), `resolved_at`, `resolved_by` (who approved or denied it), `spend_limit` (the configured cap) and `spend_summary` (the member's effective-limit row). Kofi marks `resolution`, `resolved_at`, `resolved_by`, `spend_limit` and `spend_summary` as nullable, since their types allow `null`, and checks `status` for `"approved"`.